A legal ops lead inherits a request to review an AI tool that routes employee IT tickets. Nobody has told him whether it is still an idea or has been running for a year.

When he runs the aia-generation skill from the AI Governance plugin in Anthropic's claude-for-legal repository, Claude asks about three things during intake for the AI impact assessment. Stage: "Is this system (a) proposed and not yet built, (b) in pilot, (c) live in production, or (d) live and scaled?" Scale: roughly how many individuals it affects per month or year, and how long it has been running. History: whether it has been assessed before, and whether it has produced decisions that were challenged, appealed or reversed. The stage answer matters because the skill gives different kinds of review to systems at different stages.